A warehouse team builds an inventory assistant on the Claude API TypeScript SDK. Their code rebuilds the system prompt on every call, collects tools from plugins in whatever order they load, and sprinkles live stock counts through the instructions. They want repeated requests to reuse the shared opening content.

Prompt caching does this, and it matches on the prefix, the leading part of the request. Any byte change in the prefix invalidates everything after it, which leads to three design habits.

First, freeze the system prompt so that its text is the same on every call. Second, give the tools a deterministic order, for example by sorting them the same way each time. Third, place volatile content deliberately: stock counts belong after the stable material, where a change invalidates less of it.

With that structure in place, they can add top-level `cache_control: { type: "ephemeral" }` to `client.messages.create`.